# Glossary for a Claude Sonnet 5.6 migration

Five terms come up often when Messages API code is pointed at `claude-sonnet-5-6`. Each entry says what is different about the term on this model.

**Context editing.** A feature that removes older material from a conversation. Its `clear_tool_uses_20250919` strategy clears old tool results. Once a result is gone, Claude Sonnet 5.6 can make up the values it contained, and Claude Sonnet 5.5 has the same weakness. Confirm that your agent holds on to the results it depends on.

**Effort level.** A request setting with values such as `medium` and `high`. When a request omits it, Claude Sonnet 5.6 uses `medium`. Claude Sonnet 5.5, Claude Sonnet 5 and Claude Sonnet 4.6 used `high` in the same situation. Ask for `high` by name to stay there, or try several levels before choosing.

**Minimum cacheable prompt.** The shortest prompt that prompt caching accepts. It is 512 tokens on Claude Sonnet 5.6. The figure is 1,024 on Claude Sonnet 5, Sonnet 4.6, Sonnet 4.5 and Sonnet 4, and 4,096 on Claude Haiku 4.5, so prompts that were too short for those models may now qualify.

**Ramp limit.** A limit that Claude Sonnet 5.6 has for itself, apart from its rate limits. On the Claude API, the rate limits are shared with Claude Sonnet 5.5, including custom ones. The ramp limit is not shared, which is why heavy traffic should be shifted over gradually.

**Thinking summary.** A summary of the model's reasoning. Claude Sonnet 5.6 sends each one only when the reasoning is over. An interface that streamed summaries needs a different progress signal, or it can use thinking titles, a beta replacement.